**Working out what to send to a Spring AI `@Tool` method over MCP**

To find the tool name and argument keys that a client needs for the Spring AI Java weather server, read the server's method signature. The server is a Model Context Protocol (MCP) example using protocol version 2025-11-25, and it declares:

```java
@Tool(description = "Get weather forecast for a specific latitude/longitude")
public String getWeatherForecastByLocation(double latitude, double longitude)
```

The method name serves as the tool name, and `latitude` and `longitude` serve as keys. A Java client packs both into a `CallToolRequest`:

```java
new CallToolRequest("getWeatherForecastByLocation",
    Map.of("latitude", 47.6062, "longitude", -122.3321))
```